While writing a validation function for a patent-search agent, a developer finds herself coding one set of rules for Claude Fable models and a second set for Claude Mythos models. The function checks which model may guide which.

She is configuring the advisor tool, in beta on the Messages API (header `advisor-tool-2026-03-01`), where the executor model performs the task and the advisor model offers strategy. For pairing purposes, one rule per version is enough. At version 5, 5.1 or 5.2, Fable and Mythos share one list of accepted advisors when they act as executors. As advisors, they are valid for the same executors. They can also advise each other, so `claude-mythos-5-1` may advise `claude-fable-5-1` and the reverse.

The equivalence holds within a version only. A Claude Fable 5.2 executor rejects `claude-mythos-5-1`, just as it rejects `claude-fable-5-1`, with a `400 invalid_request_error`.